**What to send when the help desk asks about a Claude Desktop problem**

If a Claude for Government user reports that something in Claude Desktop is broken, the help desk may want a file attached to the ticket. The user should read through that file first to see what information it would share. To produce it, go to Troubleshooting in the app's Help menu, create it there, and export it. The file is the diagnostic report.